**Can I get Claude to change how it behaves in our Slack channel without filing a request with an admin?**

Yes. In Claude Tag, channel members make several changes by telling Claude in the channel, and no admin takes part:

- Output format: "remember for this channel: post reports as a table"
- Chattiness: "ask before posting anything longer than a screen"
- Thread following: "stay quiet in this thread unless someone tags you"
- Scheduled work: "every morning at 9, post a digest of open threads"

Each of these goes into channel memory, the facts Claude keeps while working in that channel. To confirm a change took hold, ask "what do you remember about this channel?" and correct anything that is wrong.